**Quick one: does a `self` subagent freeze its web restrictions at session creation like the other listed agents?**

It has nothing to freeze. In a Claude Managed Agents (beta) multiagent session, this entry in the `predefined_agents` list of `subagents` carries no web settings of its own:

```json
{"type": "self"}
```

It follows the current `web_search` and `web_fetch` settings of the session's agent. If you update the tools of an idle session and change `allowed_domains` or `blocked_domains`, the `self` entry follows the new lists, which every thread applies from its next turn. Other listed agents differ: their own lists stay as their definitions set them when the session was created, and those lists are enforced alongside the session agent's current ones.